Developers who work behind a Claude apps gateway with spend limits got two places to see the spend limit in Claude Code 2.1.251. One is visual, a Spend limit bar added to the `/usage` command. The other is data for the status line, delivered in a new field whose name is `rate_limits.spend_limit`.